**One edited message decided the result**

In an observation from 2026-10-14, a single change separated kept reasoning from dropped reasoning: whether the first user message had been edited. The `thinking` blocks came from Claude Sonnet 5.5 or Claude Haiku 5.5 and were replayed to Claude Opus 5.5. An untouched history returned no findings (`[]`). The edited history caused a drop, because the prefix check of preserved thinking found different content before the blocks, and it was reported as `prefix_binding_mismatch`.